Requests to dhcfp.nv.gov are sent on with a 301 to nevadamedicaid.nv.gov. West Virginia's Medicaid policy manuals live at bms.wv.gov, and the earlier dhhr.wv.gov/bms paths no longer worked. For Alaska, the billing manuals were found on the DHSS extranet after manuals.medicaidalaska.com failed to resolve with NXDOMAIN. Each of these relocations was noted during the state Medicaid policy scrape and appears in `STATES.md`, the checklist of the fraud-detection skill in Anthropic's `anthropics/healthcare` repository.